The remedy for `grant_required` depends on whether your organization has Legacy Zero Data Retention (ZDR). The Claude Admin API can return this code, without creating anything, when a Create Workspace request attaches your Amazon S3 bucket under Enterprise Frontier Safeguards (beta). If Anthropic approved only specific workspaces, a new one falls outside that approval. With Legacy ZDR, contact your Anthropic account team. Without it, take three steps: create the workspace with no bucket, ask your account team to have it approved, and attach the bucket afterward.